The owner of a bike-rental booking service asks for the Rust chat assistant to reach Claude through the company's AWS account. Its developer has run only `cargo add anthropic` so far and is about to hand-write request code for Amazon's endpoint.

None of that code is needed. The Claude API Rust SDK, currently in beta, supports cloud platforms directly, and each one is switched on separately with a Cargo feature (an optional part of a crate, enabled by name). For Amazon Bedrock the command is:

```bash
cargo add anthropic --features bedrock
```

Every supported platform also has a dedicated client inside the `anthropic::platforms` module, such as `anthropic::platforms::bedrock_mantle`. Create that client from the platform's `Client::from_env()` or `ClientBuilder::from_env()`, since `Client::builder()` finds no credentials. Models available only on `bedrock-runtime`, such as Claude Opus 5.6, need the `bedrock` module instead of `bedrock_mantle`.